**Q: `container` in Claude batch params: what is it, and what type does it take?**

On the Claude API's beta Message Batches endpoint, `POST /v1/messages/batches`, `container` is a container identifier for reuse across requests. It belongs in the `params` object of an individual request, where that request's Messages API creation parameters live, alongside `model`, `max_tokens` and `messages`.

The value can be given as a string or as a `BetaContainerParams` object, and null is also accepted. The parameter is optional, so a request in the batch can leave it out. Include it when a request should identify a container to reuse.